"Looks like a typo, removing the stray underscore," reads a pull-request comment on a meal-kit company's Ruby service, which forwards customers' delivery changes to a Claude session. The reviewer is pointing at a method name that ends in `_`.

The underscore should stay. In the Anthropic Ruby SDK, the method that sends session events is named `send_`, and its full call path is:

```ruby
client.beta.sessions.events.send_
```

In that path, `client` is an `Anthropic::Client`, followed by the `beta` namespace, then `sessions`, then `events`, and finally `send_` with its trailing underscore.

The same name applies when the service adds OpenTelemetry tracing. Calling `client.beta.sessions.events.send_` inside one of the service's own spans, such as a `tracer.in_span("update_delivery") do ... end` block, places the SDK span within that span and the Claude API span within the SDK span.